**`--plugin-dir` for a plugin that managed settings block**

`--plugin-dir` loads a plugin folder for a single Claude Code session, including a skills-directory plugin (one in `~/.claude/skills/` or a project's `.claude/skills/`) that managed settings otherwise skip. Start `claude` from your shell with the flag and the folder's path. It works unless your administrator has turned off that flag too. The alternative that isn't limited to one session is to add the plugin to a marketplace your organization allows and install it from there.

```bash
claude --plugin-dir <path-to-plugin-folder>
```